A paused state for new campaigns, a draft state for new campaigns on LinkedIn, and a preview shown before account changes: these are the stated defaults of a plugin that operates on live social ad accounts from Claude. The listing's wording is "New campaigns start paused or, on LinkedIn, as drafts, and account changes show a preview first." The plugin is Social Ads by OG in the Claude marketplace.